Debugging a Claude Managed Agents run after it has ended depends on a record of that run, and the session itself is that record. Leaving the session in place, without archiving or deleting it as automatic cleanup, preserves it for later troubleshooting. The place where a developer inspects such a session is the Console session viewer.